**Q: Where are the admin settings for Claude in Chrome? Which plans have them?**

Admin controls for Claude in Chrome, the browser extension that lets Claude read, click and navigate websites for users, are available on Team and Enterprise plans. To reach them, sign in to Claude with an Owner or Primary Owner account, then go to Organization settings > Claude in Chrome. The direct address is claude.ai/admin-settings/browser-extension. That page holds the **Enable for your team** toggle, which switches the extension on or off for the whole organization. If you can't find the page, check that you are signed in with your Owner or Primary Owner account.